Two clients can read the same Claude Managed Agents session and see different things: one gets assistant text in fragments during generation, the other gets only finished messages. The difference is that live previews are requested separately by every stream connection. Over HTTP, a client that wants both previewable types names each one in its own copy of the query parameter:

```
GET /v1/sessions/{id}/events/stream?event_deltas[]=agent.message&event_deltas[]=agent.thinking
```

The parameter doing this work is `event_deltas[]`. Its Python SDK form, here asking for message text only, is `client.beta.sessions.events.stream(session_id=session.id, event_deltas=["agent.message"])`.